**Enterprise readiness checklist for Claude Design**

Claude Design is offered on Free, Pro, Max, Team, and Enterprise plans, but Enterprise organizations have different defaults and extra controls. Work through these items as an Enterprise owner or admin.

☐ **Note the default-on date.** Team plans already have Claude Design on by default. On Enterprise, it turns on by default on October 15, 2026. Owners may enable it earlier.

☐ **Check the Artifacts settings.** Standalone Claude Design at claude.ai/design is closing. So that users can migrate their design systems (the saved brand, typography, color, and component definitions), make sure Artifacts and Design systems are both on in Organization settings > Artifacts before the site closes. Design systems is off by default on Enterprise.

☐ **Decide who governs design systems.** By default, anyone with Claude Design access can create and edit them. The Enterprise plan lets you restrict who can publish design systems, set the organization default, and delete design systems.

☐ **Map people to the four recommended phases.**
1. A group of 2–4 trusted designers and design leads builds and validates the design system and product templates, with a brand-consistency review at the end.
2. The full design team stress-tests it on real projects.
3. Product managers, UX researchers, and adjacent functions come on board.
4. The entire organization, or chosen departments, gets access.

☐ **Size each wave as you see fit.** No strict limit applies to the number of users onboarded at once; the phases are a recommendation aimed at quality and adoption.